Argo CD, `kubectl apply` and Kustomize installs of a Claude Enterprise MCP tunnel use the Helm removal instructions wherever their tool has none of its own. When stopping the stack, they drop `helm uninstall` together with the `&&` before it, which leaves:

```bash
kubectl -n mcp-tunnel scale deployment/mcp-tunnel --replicas=0
kubectl -n mcp-tunnel wait --for=delete pod --timeout=330s \
  -l app.kubernetes.io/instance=mcp-tunnel,app.kubernetes.io/component=gateway
```

Argo CD has one more requirement: automated sync is turned off before these commands run.